`prevent_destroy` stops Terraform from destroying resources for a customer-owned Google Cloud bucket only while the setup file is present. With Enterprise Frontier Safeguards (EFS, in beta), where that bucket holds a workspace's Sealed Safety Data, keep the setup file together with its Terraform state. If the file is missing, Terraform plans to destroy everything that remains in the state, and `prevent_destroy` no longer blocks it. The warning matters when you stop using the bucket, because removing Anthropic's grants is itself done with a targeted `terraform destroy`.